**Choosing a text extraction tool for PDFs**

The kind of text wanted and the size of the document decide the tool in "PDF Processing Advanced Reference", which is part of the pdf skill in Anthropic's claude-agent-sdk-demos research agent. Tables and other structured data go to pdfplumber. Very large documents are the case where `pypdf.extract_text()` should be avoided. If plain text is all that is needed and speed matters most, the reference ranks `pdftotext -bbox-layout` as fastest.